When an organization's OpenTelemetry export target in the Claude API needs new settings, a different state, or a different set of covered workspaces, the change is made with a POST request. Put the destination's ID, a value shaped like `tdst_...`, at the end of the path as `destination_id`:

```
POST /v1/organizations/telemetry_destinations/{destination_id}
```

This beta operation is named Update a Telemetry Destination.